**Launch errors from `claude --advisor`**

The `--advisor` flag sets Claude Code's deprecated advisor, a second model that Claude consults during a task, for one session. Claude Code exits with an error at launch in four cases:

* The session's main model has no advisor support.
* The requested model can't act as an advisor, as with Haiku 4.5.
* An `availableModels` allowlist excludes the requested model.
* Fable was requested and the account still requires the usage-credits consent.

Background sessions are the exception. When one is started with `--advisor` and any of the four cases applies, it starts without the advisor and does not exit.